Unifying the prompt and tool list across models, then clearing all earlier thinking a single time, is the fallback for one specific preserved-thinking situation on Claude. It applies when the models in a conversation each have a separate `system` or `tools`, one of them checks the history behind thinking blocks that another produced, and `prefix_mismatch_behavior` cannot be set to `"drop_block"`. That value is out of reach whenever the requests are not using `adaptive` thinking.